Following an office move, a facilities director wants to check which addresses the company's Zoom phones have on record for emergencies. She asks an engineer for a read-only report and the permission it would take.

The engineer finds the answer in the Classic OAuth Scopes reference of the Zoom plugin, in Anthropic's knowledge-work-plugins repository. The scope `phone:read:admin`, a named permission described as "View all users' phone information", lists these emergency APIs: List emergency addresses, Get emergency address details, List emergency service locations, Get emergency service location details, List default emergency address users and List nomadic emergency services users. It lists location APIs too: List tracked locations, List real time location for users, List real time location for IP phones, List detectable personal location users and List users permission for location sharing. The report can start from List emergency addresses.